An instructor building a sample app for a workshop, a haiku-collection editor in which Claude revises poems saved on disk, drafted a slide of quick facts about the feature it relies on. One bullet read only "ZDR: yes," and she wanted to check it before presenting.

The feature is the text editor tool on Claude Platform, named `str_replace_based_edit_tool`. ZDR stands for zero data retention, and the tool is eligible for it, but the bullet needs a caveat: restrictions apply to Covered Models. A second point belongs on the same slide. The tool is client-side and runs in the developer's environment, meaning that Claude requests commands such as `view` or `str_replace` and the sample app's code executes them on the poem files.

Her corrected bullet read: "ZDR eligible; restrictions apply to Covered Models; client-side tool run in your environment."